**Seeing which commands and tools ran in Claude Code telemetry**

Bash commands, tool input, skill names, user-authored workflow names and MCP server and tool names are tool parameters, and Claude Code leaves their logging off by default. Setting `OTEL_LOG_TOOL_DETAILS` to `1` puts them into OpenTelemetry tool events and span attributes. MCP names can still show up with it off, in two ways: span attributes like `tool_name` carry them whatever the setting, and Claude Desktop-owned sessions keep `mcp_server_name`/`mcp_tool_name` on `tool_decision`/`tool_result` events for the app's in-process servers.

```bash
export OTEL_LOG_TOOL_DETAILS=1
claude
```